An operations director at a regional health company notices that many departments check US provider details in their own ways, and she wonders whether one tool in Claude could serve them all.

Claude's NPI Registry connector, which validates, looks up and searches providers by National Provider Identifier (NPI), suits these roles:

- Healthcare administrators verify credentials, validate billing information and maintain provider directories.
- Healthcare IT developers build provider lookup features and validate NPIs in EHR systems.
- Compliance officers review the license numbers and states on a record, validate NPIs for regulatory submissions and audit enrollment data.
- Medical affairs teams locate key opinion leaders.
- Healthcare recruiters find providers by specialty and location.
- Clinical research coordinators check US-based trial investigators.
- Health services researchers analyze provider distribution patterns.

One limit applies to every role: an NPI record is not proof of a license, and the state licensing board confirms active status.